In a paint retailer's room visualizer, the render tool replies "Still working, picture details soon" and the developer plans to send the real outcome later for the same call.

Those words alone leave no way to do that. With async tools on the Claude Messages API, a late result is another `tool_result` block for an earlier call, and a call accepts one only if its first result has `status: "running"`. A first result with no `status` is final, whatever its `content` says. The other two values, `completed` and `failed`, mean that the call has ended, so they don't make it async either.

The first result should look like this:

```json
{ "type": "tool_result", "tool_use_id": "toolu_01", "status": "running", "content": "Render job room-5 is still running." }
```

A request whose `messages` contain a running or late result must also have the wait tool in `tools`, with `type` `wait_20261101` and `name` `wait`.